2,000 simulated games is the amount of testing that one Claude marketplace listing promises for a custom tabletop game. The game can be a board game or a card game, and its subject can be a person's family, their friends or an idea they have. By the listing's own account, the result consists of rules, board and cards in a form that is ready to print. The plugin making this claim is called Board Game Design, and its page is claude.com/marketplace/plugins/board-game-design.